**Which connection carries what in a live Zoom media pipeline**

A backend receiving live Zoom audio, video, transcripts, chat or screen share does not get that data on the socket that controls the session. Authentication handshake, heartbeats and start/stop travel over one WebSocket, named Signaling, while the content itself arrives over a second, named Media. This split into a control plane and a data plane is how Zoom Realtime Media Streams (RTMS) is built, as described by zoom-rtms, a reference skill in the partner-built Zoom Plugin in the anthropics/knowledge-work-plugins GitHub repository.